# Reference entry: `POST /v1/oauth/par` on auth.claude.com

**Purpose.** This endpoint accepts a pushed authorization request (PAR) for Sign in with Claude, a Beta Service whose endpoints and parameters can change. No SDK covers `auth.claude.com`, so it is called over plain HTTP.

**Caller.** Your back end posts to `https://auth.claude.com/v1/oauth/par`. The browser does not visit this path.

**Example body**, as passed to `httpx.post(..., json=...)` in Python:

```python
{
    "response_type": "code",
    "client_id": CLIENT_ID,
    "redirect_uri": REDIRECT_URI,
    "scope": "openid email",
    "state": state,
    "nonce": nonce,
    "code_challenge": code_challenge,
    "code_challenge_method": "S256",
    "client_assertion_type": JWT_BEARER,
    "client_assertion": client_assertion(),
}
```

`CLIENT_ID` and `REDIRECT_URI` are your app's values, and `JWT_BEARER` is a constant holding the assertion type. The function `client_assertion()` returns a short-lived JSON Web Token issued by your identity provider.

**Differences by client.** A public client has no assertion and omits both `client_assertion_type` and `client_assertion`. An app with a client secret sends `client_secret` where those two fields would go.

**Success response.** The status is HTTP 201:

```json
{
  "request_uri": "urn:ietf:params:oauth:request_uri:EXAMPLE",
  "expires_in": 600
}
```

The `expires_in` value means that the `request_uri` can be used for 600 seconds.

**Companion endpoint.** PAR involves a second path on the same host. Once the back end holds a `request_uri`, it replies to the user's click with a 302 that points at `https://auth.claude.com/oauth/authorize`. The query string of that URL has two parameters, `client_id` and `request_uri`, and none of the other fields from the body.